**Handing an MCP server's tools to Claude from C#**

For Claude to use the tools on a Model Context Protocol (MCP) server, the C# example client includes them with each query. It first fetches them with `ListToolsAsync()` on its connected `McpClient`, then spreads them into the `Tools` property of an options object that also limits output to 10000 tokens through `MaxOutputTokens`. That object is a Microsoft.Extensions.AI `ChatOptions`, passed to the chat client (`anthropicClient`) next to the user's `query`.

```csharp
var tools = await mcpClient.ListToolsAsync();
var options = new ChatOptions { MaxOutputTokens = 10000, Tools = [.. tools] };

await foreach (var message in anthropicClient.GetStreamingResponseAsync(query, options))
{
    Console.Write(message);
}
```